Screen reader support in Claude Desktop improved in v18.19841.1 (2026-12-01). VoiceOver commands stopped opening Quick Entry. Quick Entry's controls on macOS received names, and so did its window on Windows and Linux. The "Couldn't connect to Claude" screen and the crash screen began taking focus. After a screen reader reached a blank area, pressing Tab returned to Claude.